**Stopping a self-paced /loop in Claude Code**

*I started `/loop` with no interval, so Claude decides the timing. Since there's no fixed schedule, I figure it isn't tracked anywhere and just runs forever. How do I get rid of it?*

It is tracked, and it doesn't run forever. A dynamically scheduled loop, meaning one where Claude chooses the delay after each iteration, appears in your scheduled task list. You can therefore ask Claude to list it or to cancel it, for example:

```text
list my scheduled tasks and cancel the CI loop
```

If you never cancel it, the loop expires 30 days after it starts.